A product manager keeps getting asked for exact values behind a static chart, and she would like a version her teammates can hover over and open as a file. For interactive charts, the data-visualization skill in Anthropic's Data Analyst plugin uses Plotly Express, imported as `px`. Its line pattern colors one line per category, sets the hover mode to `'x unified'` and writes the result to an HTML file.

```python
import plotly.express as px

fig = px.line(df, x='date', y='value', color='category',
              title='Interactive Metric Trend',
              labels={'value': 'Metric Value', 'date': 'Date'})
fig.update_layout(hovermode='x unified')
fig.write_html('interactive_chart.html')
```

When she wants to compare two metrics instead, the skill's scatter pattern adds `color`, `size` and `hover_data` arguments, the last naming extra columns to show on hover.

```python
fig = px.scatter(df, x='metric_a', y='metric_b', color='category',
                 size='size_metric', hover_data=['name', 'detail_field'],
                 title='Correlation Analysis')
fig.show()
```